`data_retention_periods`, of type `data_retention`, gives the retention periods in force, keyed by data type, in the Compliance API response for `GET /v1/compliance/organizations/{organization_id}/settings`. Each period is `fixed` (a `duration` and a `timescale` of `day` or `month`, measured from each item's last activity) or `indefinite` (kept with no time limit). The key `all` covers every data type and is the only key when present. A missing key means no organization-level administrator-configured period is in force for that type, although Anthropic's service defaults may still apply.

```json
{
  "type": "data_retention",
  "name": "data_retention_periods",
  "value": {"all": {"type": "fixed", "duration": 6, "timescale": "month"}}
}
```